`BetaMessageParam::Content` and its non-beta counterpart `MessageParam::Content` are absent from v2 of the Claude API Ruby SDK (API version `2026-10-21`). Their replacements are `Anthropic::Beta::BetaMessageContentParam` and `Anthropic::MessageContentParam`. A system message is the exception: its content constant is `SystemMessageParam::Content`, or `BetaSystemMessageParam::Content` in beta. Constants that start with `Beta` sit under `Anthropic::Beta`, the rest under `Anthropic`. The `Role` enum modules are kept.